# Design note: webhook effects of archiving and deleting Managed Agents resources

Our cleanup job archives and deletes Claude Managed Agents resources. This note records which webhooks (beta, `managed-agents-2026-04-01`) each action produces, so the event consumer can tell side effects from surprises.

**Vaults fan out to credentials.** Archiving a vault emits `vault.archived` and one `vault_credential.archived` per credential inside it. Deleting a vault emits `vault.deleted` and one `vault_credential.deleted` per credential. The consumer must accept such a burst. The remaining events in this family are `vault.created`, `vault_credential.created` and `vault_credential.refresh_failed`.

**Agents affect deployments in two ways.** Archiving an agent archives its deployment, and `deployment.archived` is emitted just as it is for a direct archive. Deleting the agent behaves differently. A scheduled deployment is archived only when its next scheduled run comes due, so the event is delayed. A deployment with no schedule is not archived automatically at all, and the cleanup job has to archive it explicitly.

**Sessions report their own end in one place.** Archiving a whole session appears as `session.status_terminated`. The primary thread never produces `session.thread_terminated`. That event belongs to the child threads of multiagent sessions, and it fires when one is archived or exhausts its retries.

**Environments stay quiet on repeats.** The events are `environment.created`, `environment.updated`, `environment.archived` and `environment.deleted`. Archiving an environment a second time emits nothing, so the job must not wait for a confirmation webhook in that case. Deleting an environment that is already archived does emit `environment.deleted`. Updates that change no field, and an environment's work items, generate no webhooks.